**Q: ITAR workloads with Claude Mythos: which region came first?**

AWS GovCloud (US). According to Anthropic's November 30, 2026 announcement, it is the first region where approved customers can use Claude Mythos with workloads subject to ITAR. The condition to note is "approved": Claude Mythos 5.2 is reached through Amazon Bedrock in AWS GovCloud (US) only by organizations verified through Anthropic's Cyber Verification Program that meet additional eligibility requirements. Alex Martinez of AWS, quoted in the same announcement, described the region as "infrastructure built for ITAR workloads and operated by U.S. citizens."